A corporate development manager needs to estimate what an acquisition target is worth from its future cash flows, and her CFO will ask how the number moves when assumptions change. The Discounted Cash Flow (DCF) modeling Skill in Claude for Financial Services fits this job. It builds DCF valuation models with WACC calculations, scenario toggles, and sensitivity tables.

She receives three deliverables:

- an Excel DCF model with detailed cash flow projections and valuation
- a sensitivity analysis showing the impact of key assumptions
- an executive summary with the valuation range and key drivers

Suggested data sources are FactSet, CapIQ, or Daloopa for public company fundamentals, FactSet for consensus estimates, and broker research. A request such as "Create a DCF model for Company XYZ" makes Claude use the Skill. It is in research preview, open to Claude for Financial Services users who join the waitlist and receive access.